Matching actors from a Claude usage report against an organization's own list of service accounts can leave one unmatched. Traffic from service account keys resolves to the linked account, with the key recorded in `api_key_id`, and traffic from Workload Identity Federation tokens resolves to the account each token acts as. The exception in the beta Usage and Cost Analytics API is token usage from some Claude Managed Agents sessions. Its `actor` is missing from that list because it's an Anthropic-managed service account, identified as `svac_...`.